**How repeated `ant apply` runs avoid duplicate resources**

Applying the same agent file a second time should update the existing Managed Agents agent rather than make another. Anthropic's `ant` CLI manages this by remembering IDs. A run of `ant apply` (version 2.18.0 or later) shows its plan, then creates or updates what differs, and records every resource's ID in a lock file.

```sh
ant apply agents/summarizer.md environments/cloud.yaml
```

Later runs depend on that record to target the same resources, which is why it belongs in version control alongside the definitions. Its name is `claude-lock.json`.